**Q: So my app shows a spinner until the first `background_tasks_changed` message arrives with the starting list, and after launch it can spin for ages. Also, after a process restart the old tasks linger. What am I missing?**

There is no starting list to wait for. The TypeScript Agent SDK emits no `background_tasks_changed` message (`SDKBackgroundTasksChangedMessage`, Claude Code v2.1.203 or later) at startup. The message reports the live set of background tasks when that set changes, such as when a task starts.

Both problems have the same fix. Whenever the session's CLI process, the Claude Code process behind the session, starts or restarts, reset your background-task set to empty and render that empty state. The next membership change repopulates it with the full live set.